**Q: Which field turns on visible thinking for Claude Sonnet 5.6? We have Python, Ruby and Go clients.**

The field is `display`, and it sits inside the thinking configuration. The Ruby SDK spells it `display_`, and the Go and C# SDKs spell it `Display`. It takes `"updates"` or `"summarized"`. In Python:

```python
client.messages.create(
    model="claude-sonnet-5-6",
    max_tokens=16000,
    thinking={"type": "adaptive", "display": "summarized"},
    messages=[{"role": "user", "content": "..."}],
)
```

The `"updates"` value also requires the `thinking-display-updates-2026-08-18` beta header. Without a `display` setting, Claude Sonnet 5.6 sends `thinking` blocks that hold a signature and no text.

On the rendering side, show `text` blocks and non-empty `thinking` blocks in the order they arrive. You can also ask in your prompt for progress updates, which the model writes between tool calls.